**Diff view file list in Claude Code cloud sessions**

The diff view of a Claude Code cloud session, a session that runs on cloud infrastructure, lists the files that the session changed. When it compares against the base branch, that list can miss a file in two situations. If nothing has been pushed yet, the list can omit changes made by commands Claude ran, such as a formatter. If changes have been pushed, it can omit changes made after the last push. The fix is the same in both cases: ask Claude to commit and push, which adds the missing change to the list.